# How to edit an existing Word document with the docx skill

These steps come from the docx skill in Anthropic's claude-agent-sdk-demos repository on GitHub, where it is part of the resume-generator demo. They rely on the fact that a .docx file is essentially a ZIP archive: it contains XML files and other resources that can be edited, so the procedure opens the archive, changes what is inside and packs it again.

**Step 1. Read `ooxml.md` in full.** The skill labels this step mandatory. The file runs to about 600 lines and documents the Document library API along with XML patterns for editing document files directly. Claude is instructed to read it from start to finish and never to set range limits on the read. The same rule covers new documents, where the required reading is `docx-js.md`, about 500 lines on syntax, critical formatting rules and best practices.

**Step 2. Unpack the document.**

```bash
python ooxml/scripts/unpack.py <office_file> <output_directory>
```

**Step 3. Write and run a Python script that uses the Document library.** This is a Python library for OOXML manipulation, OOXML being the XML content of the Word file. Infrastructure setup is handled by the library automatically. Common operations have high-level methods, and complex scenarios can work on the underlying DOM directly through the library. The "Document Library" part of `ooxml.md` describes its use.

**Step 4. Pack the final document.**

```bash
python ooxml/scripts/pack.py <input_directory> <office_file>
```

The two scripts take their arguments in opposite orders. `unpack.py` is given the office file first and the output directory second, while `pack.py` is given the input directory first and the office file second.